The `user_ids[]` query parameter filters List Effective Spend Limits, a Claude API endpoint limited to Claude Enterprise organizations, down to chosen members. Each entry is a tagged user ID, meaning an identifier of the form `user_...`. The parameter is optional and takes no more than 100 entries.

```bash
curl -g "https://api.anthropic.com/v1/organizations/spend_limits/effective?user_ids[]=user_01WxYzAbCdEfGhJkMnPqRsTu" \
    -H 'anthropic-version: 2026-10-21' \
    -H "Authorization: Bearer $ANTHROPIC_API_KEY"
```